# Design Note: Connecting Two In-House Tools to Claude

## Context

Our team has built two tools that we want Claude to use. The first is an order lookup service that has a public URL. The second is a helper that reads the clipboard and starts local processes on a developer's machine, and it has no cloud version. Claude offers remote connectors, which connect through the web, and desktop extensions, which connect through the Claude Desktop app.

## Decision 1: order lookup as a remote connector

A self-built tool with a public URL is connected as a remote connector, added as a custom connector. This suits how we use order lookup, because people want it at a desk and on a phone. Remote connectors work on web, mobile, Cowork, Claude Desktop and Claude Code, and a connected tool is available on all of them without additional setup.

## Decision 2: the helper as a desktop extension

The helper needs OS-level access, a category that covers the filesystem, the clipboard and local processes. It also has nothing in the cloud to connect to. Both points lead to a desktop extension, which is the route for something self-built that runs locally. We accept the consequence that the helper will be available only in Claude Desktop and Claude Code.

## References for the builders

Whoever builds the remote connector should follow the connector building docs. Whoever builds the local one should follow the MCPB guide.